**We're cleaning up old project channels. Claude Tag is in read-only mode and claude.ai won't let me remove one, yet another vanished when a coworker deleted it in Slack. Why the difference?**

The two actions fall under separate rules. Removing a channel from Claude Tag by hand is refused while read-only mode is on, unless that channel has a setting that stops the Claude Tag API from removing it. Deleting the channel in Slack is allowed, and the deletion also removes it from Claude Tag, which is what happened with your coworker's channel.

The opposite direction is restricted too: setting a channel up in claude.ai's administrative settings is refused. The Claude Tag API is in beta and available to Claude Enterprise organizations only.